A developer writing a Python support chatbot for a solar panel installer wants it to greet people as a named assistant with a clear job, and is unsure what the system prompt should contain.

Anthropic's example customer support chatbot for Claude keeps the system prompt to a brief role definition, stored in a file called `config.py`:

```python
IDENTITY = """You are Eva, a friendly and knowledgeable AI assistant for Acme Insurance
Company. Your role is to warmly welcome customers and provide information on
Acme's insurance offerings, which include car insurance and electric car
insurance. You can also help customers get quotes for their insurance needs."""
```

The text names the persona (Eva), the company (Acme Insurance) and the duties: welcoming, informing and helping with quotes. The solar developer substitutes their own name, company and duties. Longer material stays out, because Claude works best with most prompt content in the first `User` turn, role prompting being the sole exception.